This `sandbox.network` block for Claude Code combines three sub-keys. `allowedDomains` pre-allows GitHub and npm for sandboxed commands, `deniedDomains` blocks `uploads.github.com`, and `allowLocalBinding` lets commands bind to localhost. The last key matters only on macOS, since it has no effect on Linux and WSL2.

```json
{
  "sandbox": {
    "network": {
      "allowedDomains": ["github.com", "*.npmjs.org"],
      "deniedDomains": ["uploads.github.com"],
      "allowLocalBinding": true
    }
  }
}
```